Image inputs and the use of multimodal features are the two examples that an Anthropic customer case study offers of Claude capabilities adopted by a coding platform after it launched. The platform is Windsurf, and the enhancements extended to Cascade, the AI agent that it combines with its IDE. No Claude model version is attached to these additions in the case study.